**True or false: a self-test on Agent Skills**

Agent Skills are packages of instructions, metadata and optional resources that extend Claude. Judge each statement before reading its answer.

**1. Anthropic's pre-built Agent Skills cover PowerPoint, Excel, Word and PDF.**
True. They target common document tasks in those four formats and are available on claude.ai, the Claude API and some cloud platforms.

**2. A custom Skill must be invoked by hand, while a pre-built one activates by itself.**
False. Both kinds work alike. With a supported model such as claude-sonnet-5 or claude-opus-4-7, any Skill that is available in the environment is used automatically when it is relevant to the request.

**3. In Managed Agents, the agent's `skills` array is the only way to supply skills.**
False. Attaching skills in that array is one option. Loading them from a GitHub repository mounted on the session is the other.

**4. Agent Skills are stable on more than one cloud platform.**
True. Besides the Claude API, they are stable on Claude Platform on AWS, Claude Models on Google Cloud (Anthropic managed) and Microsoft Foundry.

**5. Every Microsoft Foundry deployment can use Agent Skills.**
False. On Foundry, support is limited to deployments hosted on Anthropic.

**6. An Anthropic-hosted Foundry deployment can download a skill version's content.**
False. The skill version download endpoint, `GET /v1/skills/{skill_id}/versions/{version}/content`, is not supported on Foundry.